The Social Media & Scheduling - Automations.app plugin, listed in the Claude marketplace, creates posts for 12 platforms according to its listing. In the order the listing gives them, the platforms are Instagram, Facebook, LinkedIn, TikTok, YouTube, X (Twitter), Threads, Pinterest, Bluesky, Snapchat, Reddit, and Mastodon.